A Claude 3D Builds request should cover three things: what the object is for, any sizes it has to fit, and how it will be made. A photo or sketch can be attached as well. Claude may respond with a few questions, such as which printer or tools the person has. The first design usually takes several minutes, and complex designs take longer. 3D Builds is Claude's artifact type for designing physical objects, in beta on Pro, Max, and Ultra plans.